Four models, Claude Fable 5, Claude Mythos 5, Claude Opus 5, and Claude Opus 4.8, were named in Anthropic's Claude changelog on July 24, 2026 as supporting a new API beta. On these models, a developer could alter a conversation's tool list from turn to turn without losing the prompt cache. The beta in question was mid-conversation tool changes.